**Scheduled agents and MOI Chat at Triple Whale: a comparison**

Triple Whale, an ecommerce analytics company covered in an Anthropic case study, gives brands two ways to get analysis: agents that run proactively on a schedule, and a chat that responds when asked.

| | Agent Library | MOI Chat |
|---|---|---|
| Mode | Proactive | Reactive |
| What it is | Pre-built, customizable agents | A natural-language component for querying business metrics |
| Coverage | Acquisition, retention, website conversion, business operations | Quick questions about business metrics |
| How it starts | The brand schedules runs at different cadences | A user asks a question |
| Reported scale | Not given separately | About 3,000 analytics requests daily |

Scheduling changes how a team learns about its business. Rather than investigating an issue after it surfaces, a brand receives morning briefings with fresh insights, which lets it spot opportunities and address problems before they escalate.

Triple Whale's agents take on large jobs. According to the case study, its Claude-powered agents, whose default model was Claude 3.7 Sonnet, process as many as 150,000 tokens of complex financial and marketing data and plan and carry out up to 1,000 different analytical steps autonomously. In one reported case, the Creative Analysis agent reviewed 600 marketing assets for a customer in 10 minutes, a task that had previously taken five hours.

MOI, which stands for Metrics, Optimization, and Intelligence, was in the middle of a model change when the case study was written: Triple Whale was shifting from GPT-4 to Claude 3.7 across its systems, the main MOI chat included. The company, initially optimized for ecommerce and retail, also planned to expand into broader industries.